**Q: My understanding is that in Claude for Financial Advisors I shouldn't register an integration until some skill uses it. Have I got that right, and where does it get registered?**

That's right. The contributing guide for Anthropic's Claude for Financial Advisors plugin says to "Add a connector only when a skill actually reads from it." Connectors are how the plugin draws live data from the third-party tools an advisor's firm already uses. Each one is declared once in `.mcp.json` and described in README.md. After an edit, confirm that `.mcp.json` is still valid JSON before pushing. Pull requests that touch that file also trigger the `check-mcp-urls` workflow, which probes every connector URL.